**I'm new to self-hosted sandboxes with Claude. I found a set of "work" endpoints in the API, like one for acknowledging work. Do I have to write code that calls them myself?**

You don't. The environment work endpoints in the Claude API (beta), including Acknowledge Work at `POST /v1/environments/{environment_id}/work/{work_id}/ack`, are called automatically by the pre-built environment worker. That worker is provided in the SDKs and the CLI, and it uses these endpoints to orchestrate sessions with self-hosted sandbox environments. The endpoints are documented as a reference, and developers do not need to invoke them directly. Run the pre-built worker and it makes the calls on your behalf.